**Decision guide: is Zoom AI Services Scribe the right tool for a transcription job?**

The partner-built Zoom plugin for Claude, kept in the GitHub repository anthropics/knowledge-work-plugins, includes a use case called Scribe Transcription Pipeline. It settles the choice of tool by asking what form the input takes and what form the output should take.

**Is the input already a file or a storage object, and is the goal a transcript?** Then the use case recommends Zoom AI Services Scribe, provided the output should be a transcript JSON payload or transcript files. Three situations fit:

- a single uploaded file that should be transcribed immediately
- an S3 archive to be transcribed in the background
- exported media files to be post-processed into searchable transcript data

**Is the input a live media stream from inside a meeting?** Scribe is not meant for live in-meeting media stream ingestion. The use case sends that work to the plugin's `rtms` skill, which covers live media streams.

**Does the design need a bot that joins as a participant and records raw media?** Bot-style participant join and raw recording also fall outside Scribe. The plugin's `meeting-sdk/linux` skill, for visible meeting bots, is the one to use.

The mistake can run in the other direction as well. Among its common failure points, the use case names choosing RTMS for offline archive transcription, a job that belongs on the Scribe list above. For anyone running Scribe batch jobs against S3, it names a second failure point: expired S3 credentials.